**Q: VS Code never complains when I pass a badly shaped request to Claude from Python. Is the Anthropic Python SDK untyped, or did I miss a setting?**

The SDK is typed, so look at your editor setting. To see type errors in VS Code, set `python.analysis.typeCheckingMode` to `basic`, which helps you catch bugs earlier.

The types come in two kinds. Nested request parameters are `TypedDict`s, the construct from Python's `typing` module that describes a dictionary's keys and value types. Responses from the Claude API arrive as Pydantic models. Together, the typed requests and responses give you auto-complete and documentation inside your editor as you write calls such as `client.messages.create(...)`.